**`description` in Update Bundle**

`description` is an optional body parameter, a string or null, of the Claude API's beta Claude Tag Update Bundle endpoint. It states what the Bundle is for and can be up to 2,000 bytes in UTF-8. Leading and trailing white space is removed from the value. Null or a blank value clears it. A Bundle is a named set of access that Claude can use in a Slack channel or workspace.

```json
{ "description": "Repositories for the release team" }
```